**Seeing tool definitions without being able to call them**

A model consulted for strategy in the middle of a Claude generation reads the application's tool definitions and system prompt in the quoted transcript, yet it is given no tools of its own to run. Context management is absent as well, and the system prompt it operates under comes from Anthropic. Those conditions describe the advisor model in the advisor tool, the beta Claude API feature in which a faster executor model asks a more intelligent one for guidance.